An aircraft-modeling hobby site caches a thick kit manual for each long chat. Its code picks `low` or `high` for the top-level `output_config.effort` depending on message length, and cache hits drop whenever the value flips.

The flip is a likely cause. In the Claude Messages API, top-level effort sets how much work Claude does for the whole request, and it also shapes the rendered prompt. A different value on the next request can therefore invalidate cached prefixes from earlier turns, wholly or in part.

The fix depends on the model. If it lacks per-message effort, choose one level when the session opens and send that same value on every request. If it supports per-message effort, as Claude Sonnet 5.5 does with adaptive thinking on supported platforms, change levels with a `system` message in `messages`, which keeps the cache.